**Q: I'm new to contracts work. What sort of things would an NDA playbook actually check in Anthropic's commercial-legal plugin?**

The nda-review skill in the commercial-legal plugin, from Anthropic's claude-for-legal repository, gives seven examples of checks that a team's NDA playbook typically covers: mutuality, term length, survival period, carveouts, governing law, restrictive covenants and fee-shifting.

Treat that list as examples. The skill does not ship with default positions on these terms, so the actual standard for each one comes from your team's playbook in `~/.claude/plugins/config/claude-for-legal/commercial-legal/CLAUDE.md`. Before Claude marks an NDA GREEN, the result that routes it to signature, the skill has it confirm each check against that file.